# Intake questionnaire: what to ask a gateway owner before connecting self-hosted Claude Managed Agents

Send these questions to whoever runs the model gateway. Each answer maps to settings that a self-hosted Claude Managed Agents server reads under `inference.provider: gateway`.

**1. Which request format does the gateway accept?**
The answer becomes `inference.gateway.format`: `anthropic-messages`, `bedrock-invoke` or `vertex-raw-predict`.

**2. Where does the model ID sit in the URL?**
For `bedrock-invoke` and `vertex-raw-predict`, write `{model}` at that spot in `inference.gateway.url`. A `vertex-raw-predict` URL has to finish with `/{model}:rawPredict`.

**3. If we stream, does the matching streamed route exist?**
With `inference.gateway.streaming` on, the server derives the address from the same URL. It adds `-with-response-stream` to a `bedrock-invoke` URL and replaces `:rawPredict` with `:streamRawPredict` in a `vertex-raw-predict` URL. We still configure the `:rawPredict` form.

**4. What credential does the gateway accept?**

| Answer | `inference.credentials.supplier` | Also required under `inference.credentials` |
| --- | --- | --- |
| A long-lived key | `env` | `env.var` |
| Microsoft Entra ID tokens for our server's Azure identity | `azure` | `azure.scope` |
| Short-lived tokens | `oauth_exchange` | `assertion.url`, `assertion.auth.type` |

**5. For short-lived tokens, how do we authenticate to each endpoint?**
Ask twice, because the two endpoints have separate settings. The callback that returns a signed assertion takes `mtls` or `bearer_file` in `inference.credentials.assertion.auth.type`. The OAuth token endpoint, if there is one, uses `inference.credentials.exchange.auth.type`. Configuring `exchange.auth` also makes `inference.credentials.exchange.client_id` mandatory, so request a client ID.

**6. Which certificate authorities should we trust for each endpoint?**
The callback's set goes in a PEM file whose path is `inference.credentials.assertion.auth.ca_file`. The token endpoint's set goes in one whose path is `inference.credentials.exchange.ca_file`.